# How to Contribute an Experimental Extension to the MCP Progressive Disclosure Working Group

The Progressive Disclosure Working Group (WG) of the Model Context Protocol (MCP) houses experimental extensions that try different ways of organizing MCP primitives (Tools, Resources, Prompts, Tasks). These steps prepare a contribution.

1. **Match the work to the scope.** The WG takes on requirements gathering (documenting use cases and constraints), pattern exploration (testing and evaluating approaches) and proofs of concept. Proofs of concept are kept in a shared repository of reference implementations and experimental findings.
2. **Raise the idea on GitHub.** Use GitHub Discussions on the `modelcontextprotocol/progressive-disclosure-wg` repository, which the WG prefers to prolonged Discord threads. Notes from the WG's synchronous calls are uploaded there too, so earlier conversations can be read before you post.
3. **Cover two languages.** An extension SHOULD support at least Python and TypeScript implementations.
4. **Show it working and explain adoption.** An extension SHOULD also include end-to-end working demonstrations and detailed instructions for how others can integrate with it.
5. **Report trade-offs from real use.** The WG is deliberately not looking for consensus early on. It aims to record trade-offs grounded in real-world experience, and it asks users of extensions for deployment experiences and feedback, which it uses to prioritize feature development and changes.

For the initial term, the facilitators are Tapan Chugh of the University of Washington (`@chughtapan`) and Sam Morrow of GitHub (`@SamMorrowDrums`). Cliff Hall of Futurescale (`@cliffhall`) is the maintainer, and Kurtis Van Gent of Google (`@kurtisvg`) is the core maintainer.